`"defer"` is a `permissionDecision` value for Claude Code `PreToolUse` hooks, meant for integrations that run `claude -p` as a subprocess and read its JSON output, such as an Agent SDK app or a custom UI. The calling process can pause Claude at a tool call, collect input through its own interface, and resume where it left off. `AskUserQuestion` is the typical case. In the main conversation of an interactive terminal session, a deferred call goes through the normal permission flow instead.